`egress-ca.crt` is the certificate authority (CA) certificate that you create for the egress gateway, the `cma-egress` proxy of self-hosted Claude Managed Agents, on Kubernetes. It uses the P-384 curve and is valid for 825 days. These commands store it:

```bash
kubectl -n cma create secret tls cma-egress-ca --cert=egress-ca.crt --key=egress-ca.key
kubectl -n cma-server create configmap cma-egress-ca --from-file=ca.crt=egress-ca.crt
```

Afterward, delete `egress-ca.key`, the CA's private key file. Anyone who holds that key can impersonate any website to your sandboxes.